When does the clock start? A craft brewery's ordering system uses Claude to write monthly sales notes for each distributor through the Message Batches API, which handles Messages requests asynchronously. The developer's script sets its download deadline by adding 29 days to the moment processing finished, and one month the results were already gone.

The 29 days are counted from the batch's `created_at` timestamp, the time it was created. The `ended_at` timestamp, which records the end of processing, plays no part in the count. Because a batch might take up to 24 hours to process, a deadline based on `ended_at` can fall after the real one.

Once 29 days have passed since `created_at`, the results can no longer be downloaded. The fix is to compute the deadline from `created_at`, or to download and save the results when the batch's `processing_status` becomes `ended`.